**Q: What type annotation do I put on my launcher's argument, and where do I import it from?**

The Python SDK's poller for self-hosted Claude Managed Agents (beta), `client.beta.environments.work.poller()`, yields `BetaSelfHostedWork` objects, imported from `anthropic.types.beta.environments`:

```python
from anthropic.types.beta.environments import BetaSelfHostedWork


async def launch_container(work: BetaSelfHostedWork) -> None:
    env = os.environ | {
        "ANTHROPIC_WORK_ID": work.id,
        "ANTHROPIC_SESSION_ID": work.data.id,
        "ANTHROPIC_WORK_SECRET": work.secret or "",
    }
```

Watch the two IDs: `work.id` identifies the work item, while the session ID is one level down at `work.data.id`. The credential that Anthropic issues for the session is `work.secret`, and `or ""` substitutes an empty string when the item carries none. Send the secret only to that session's sandbox, and never log it.